A youth soccer league's Claude agent rebuilds fixture lists only a few times a season, yet the volunteer who maintains it leaves a process running on the league's server all year, believing there is no other arrangement.

That process is an environment worker for a self-hosted sandbox in Claude Managed Agents (beta). It claims sessions from the environment's queue and runs the agent's tool calls on the league's own machine. Keeping it up constantly is just one of several supported deployment patterns:

- an always-on worker,
- workers triggered from webhooks,
- one sandbox per session.

For such occasional use, the volunteer can look at triggering workers from webhooks. Timing is forgiving: a session waits in the queue until a worker claims it, and when no worker is connected it stays queued rather than failing.